# Worked example: adapting a Cobrowse SDK sample that uses alias names

A developer begins a Zoom Cobrowse SDK integration from a sample whose configuration expects two variables, shown here with placeholder values:

```bash
SDK_KEY="your_sdk_key"
SDK_SECRET="your_sdk_secret"
```

The developer consults the environment variables reference in the Cobrowse SDK skill of the Zoom plugin, a Claude plugin found at `partner-built/zoom-plugin` in the `anthropics/knowledge-work-plugins` repository.

**Step 1: recognize the aliases.** The reference notes that some samples use the aliases `SDK_KEY` and `SDK_SECRET`. An alias is an alternative name for the same value, and these two stand for the standard keys `ZOOM_SDK_KEY` and `ZOOM_SDK_SECRET`.

**Step 2: normalize the names.** The advice given for aliases is to "normalize internally." The developer settles on the standard names and makes the borrowed code refer to them, so the project's `.env` file reads:

```bash
ZOOM_SDK_KEY="your_sdk_key"
ZOOM_SDK_SECRET="your_sdk_secret"
```

**Step 3: fill in the real values.** According to the reference, the key and the secret come from the same place. The path runs from the Zoom Marketplace to the Cobrowse/Contact Center SDK app and then to App Credentials. The developer copies both values from there in place of the placeholders.

**Step 4: check where the secret is read.** `ZOOM_SDK_SECRET` is used for SDK auth signing, and the reference says to keep it server-side. Because the sample called this value `SDK_SECRET`, the developer looks for both spellings when confirming that only server code handles it.